**`MCP_SDK_GENERATION=v1` for plain HTTP token endpoints**

`MCP_SDK_GENERATION=v1` lets Claude Code's MCP OAuth token request go over plain HTTP, so you can connect to a server with an `http://` token endpoint without changing the server. Start Claude Code with the setting, then sign in again.

```text
MCP_SDK_GENERATION=v1
```

Two risks follow. Credentials can cross the network unencrypted, and a sign-in to any of your servers can continue past the issuer check, which compares a redirect's `iss` value with the server's metadata. Serving the endpoint over HTTPS is preferable.